# Questions and Answers: Google Business Profile in Windsor.ai for Organic Traffic

**Which part of the plugin deals with Google Business Profile?**
Windsor.ai for Organic Traffic, a plugin for Claude, has a skill named `google-business-profile` that works with Google Business Profile through Windsor.ai. It also has a slash command, `/review-replies`, devoted to reviews.

**What activity figures does the skill cover?**
It covers location views, clicks, calls, direction requests and search keywords.

**Does it cover anything beyond those figures?**
Yes. Reviews and ratings, local posts and photos, and confirmed changes are all within its scope.

**How does a Google Business Profile get connected in the first place?**
Setup belongs to the `organic-traffic-get-started` skill, which takes a user through to a first answer. It handles sign-in to the Windsor.ai organic traffic MCP (Model Context Protocol) server, and it connects or reconnects sources. Google Business Profile is one of those sources, alongside Google Search Console and Google Analytics 4 (GA4).

**What does `/review-replies` do?**
The command works in three stages. It first finds reviews on Google Business Profile that the owner has not answered. It then drafts replies to them. Publishing is the final stage.

**Can the command post a reply that nobody has approved?**
According to the plugin's listing, `/review-replies` publishes the drafted replies after the user approves them, so approval comes before publication.